Mentions of the agent in Linear produce no reply, and Hana, an IT generalist at a design studio, wants to know where the known pitfalls of the setup are written down.

In the Linear × Claude Managed Agents quickstart (`managed-agents/linear` in anthropics/claude-quickstarts), that file is `skill.md`. It holds the ordered setup checklist, a debugging table, and the gotchas: workspace-scoped webhooks, `actor=app` OAuth, the 10-second ack rule, retrieve-then-filter, and the open install endpoint. The project's `CLAUDE.md` instruction file tells Claude to read `./skill.md` and walk the user through it step by step whenever the request is setup or debugging. Hana can start that guided walkthrough from the quickstart directory:

```bash
claude "walk me through setting this up"
```